The Python and TypeScript SDK helpers for Claude JSON outputs handle nonstandard schema keywords (those outside JSON Schema, such as a custom `x-order`) by moving them into `description`. Strict tools, which set `strict: true`, and raw schemas keep those keywords. Because the API returns a 400 error for most nonstandard keywords in structured outputs, the developer must remove them from strict tools and raw schemas. Some rules differ on Claude 5.5 and earlier models.